What should a wine pairing chat keep from the first half of a reply that a different model finished? Its developer planned to keep everything readable and drop the rest, but readability isn't the test; the block type is.

In Claude API server-side fallback (beta header `server-side-fallback-2026-07-01`), a refusal partway through a stream leaves the first model's blocks ahead of a `fallback` block, the marker of the handover. When the assistant turn is sent back, `text` blocks stay wherever they sit, on either side of the marker. Three types are left out when they come before the last `fallback` block: `thinking`, `redacted_thinking` and `connector_text`. The third is the one a readability rule gets wrong. A `connector_text` block holds the text that some responses have between tool calls, yet it is dropped there. After the last `fallback` block, all three types are kept.